"Prompting Claude Fable 5.1" is Anthropic's prompting guidance written for that specific model, with a focus on long-horizon and agentic work. A separate topic, preserved thinking, concerns the thinking blocks that Claude Fable 5.1 produces. It defines when those blocks stay usable in two situations: when a conversation switches between models, and when the conversation itself is changed.